**Why the AWS CLI loses its region inside Claude Desktop**

Amara's shell on her Mac exports AWS credentials, including `AWS_SESSION_TOKEN`, along with `AWS_REGION`. She reaches a server through a `ProxyCommand`, a command in her SSH config that calls `aws`. It works in her terminal. In a Claude Desktop SSH session, the AWS CLI answers `You must specify a region`.

The token variable explains it. On macOS and Linux, when the shell exports any one of `AWS_SESSION_TOKEN`, `AWS_SECURITY_TOKEN`, or `AWS_CREDENTIAL_EXPIRATION`, the `ProxyCommand` that Claude Desktop runs doesn't receive the shell's AWS credentials, `AWS_REGION`, or `AWS_PROFILE`. The CLI then reports `You must specify a region` or `Unable to locate credentials`.

Exporting `AWS_PROFILE` won't help Amara, since it is among the values left out. She should add `--profile` to the `aws` command, naming a profile in `~/.aws/config` that sets a region and gets credentials without her input.